**Accepting one subject or a family of subjects**

A federation rule in Claude Platform's Workload Identity Federation can accept JWTs whose `sub` values share a beginning, or only one exact `sub`. A trailing `*` gives the first behavior, and leaving it off gives the second, with case sensitivity in both. That value is the rule's `subject_prefix`, which despite its name is exact without the asterisk. Conditions on other top-level JWT claims are checked key by key against identically named entries in the rule's `claims` map.